A dog groomer notices that a regular who once booked every month has not come in for a long while. She would like to win him back and needs to know what to send and when.

The outreach-composer skill in Anthropic's Small Business plugin has a re-engagement sequence for a quiet customer: 3 messages over 4 weeks, each with a word ceiling.

- **Day 0, up to 90 words.** Acknowledge the gap honestly, with no pitch.
- **Day +10, up to 80 words.** Say what has changed since, such as a new service, new hours or a new capability.
- **Day +28, up to 70 words.** Give a specific, time-bound reason to come back.

The pitch is absent from the first message because, in the skill's view, a customer often went quiet for a reason. If the groomer has extended her hours, that news belongs in the second message.